Two maintenance scripts for a ski resort's snow-report assistant run at the same minute. Both rewrite its description, both report success, and only one text survives. On a busy day with many such scripts, a few calls fail outright.

Both symptoms follow from how Claude Managed Agents (beta) handles agent updates that omit `version`. Such an update applies unconditionally, whatever version the agent is at. If two concurrent updates set the same field or the same `metadata` key, the later value is kept, and neither caller receives an error. Separately, a request can fail with a 429 error when too many writes reach the agent at once.

To learn about collisions, the scripts can send the version they last read, so a stale write returns a 409. In Python:

```python
client.beta.agents.update(
    agent.id,
    version=agent.version,
    description="Summarizes daily snow conditions.",
)
```